**Q: Partway through a long chat I want Claude to work harder on the later turns. Can I change the effort level without losing my prompt cache?**

Per-message effort does that. Add a message with `role: "system"` inside `messages` and set `output_config.effort` on it. The new effort applies to later turns, and the prompt cache is preserved.

The feature is in beta, so your requests need the `mid-conversation-output-config-2026-07-01` beta header. It covers Claude Fable 5.1, Claude Mythos 5.1, and Claude Opus 5. It was announced for the Claude API on September 1, 2026, and for Google Cloud on September 3, 2026, for those three models with the same header.